A developer at an agricultural-sensor company is building an internal status dashboard. He wants a green light showing that manual edits to Claude's Slack settings are blocked, plus a button to lift the block during maintenance. He searches the Claude Tag API, which is in beta for Claude Enterprise organizations only, for a call that does either.

No such call exists. The block is Claude Tag read-only mode, an organization setting that limits manual changes in claude.ai and Slack, and no Claude Tag API endpoint reads or changes it. Endpoints also respond identically with the mode on or off, so responses give no hint of its state.

His runbook should send these tasks to an organization owner, who checks or turns off **API / Terraform read-only mode** in claude.ai on the **Advanced** tab of Claude Tag's **Slack** page: https://claude.ai/admin-settings/claude-tag/channels/slack?scopeTab=advanced